Yesterday, front-end developer Kofi told Claude Code to stop asking about his test command and about editing files. This morning the test command runs without a prompt, yet the file edits ask again. Both results are expected, because "Yes, and don't ask again" lasts a different length of time for each tool type.

For a Bash command, the approval is permanent per repository and command. For WebFetch, it is permanent per repository and domain. For WebSearch, it is permanent per repository. File modifications are the exception: that approval holds only until the session ends, and Claude Code does not save it to a settings file. Kofi's new session therefore remembers the test command in this repository but needs fresh approval for edits and writes.